To get a dharma talk, an ambient soundscape, a breathwork session, or a guided meditation by asking Claude, a person can add a particular marketplace integration. The asking happens in Claude, while playback happens in the partner's own service. The integration that works this way, as its Claude marketplace entry states, is Insight Timer.